Without a working Zapier MCP connection, Claude can still learn whether an app is listed on Zapier, though with less certainty. The fallback in Anthropic's Small Business plugin shows that the app exists there, but it leaves open which trigger or action the app offers, so that question waits until the MCP connection becomes available. For this fallback, used when the MCP is not installed or cannot be reached, the build-connector skill directs Claude to WebFetch the markdown mirror rather than the HTML page: `zapier.com/apps/<product-slug>/integrations.md`.